**Q: I've collapsed a few multi-agent setups before. Why didn't the single-agent-loop-kit support-desk audit just fold diagnostics into the main agent like returns and account?**

Because of how much it reads compared with what it hands back. The 2026-10-08 audit in anthropics/single-agent-loop-kit found that the diagnostics subagent reads about 31k tokens per call, from a 900-line log where about 7 lines matter, and returns a five-sentence answer from one brief. Traces showed a median of 31,164 input tokens and 31% of subagent time.

The verdict was therefore "as-tool", meaning diagnostics gets called as a tool with a structured result. Confidence was only medium, the one verdict not rated high. The plan left an open question: if `fetch_device_logs` could return only ERR/WARN lines or search the log, diagnostics might become a fold.